A colleague at another company told Rosa, a Claude Enterprise admin, that there is a toggle letting employees invite outside partners to view chats. She has searched the Sharing section under Organization settings > Data and privacy twice and can't find it.

The toggle is called Share chats externally. On Claude Team and Enterprise plans it lets members invite people outside the organization by email to a view-only snapshot of a chat. Not every organization has it, however. It isn't available for HIPAA-ready organizations, nor for organizations that use customer-managed encryption keys.

Rosa can stop looking: when an admin doesn't see Share chats externally, the setting isn't available for that organization. Without it, chat sharing stays inside the organization, so her members can invite only fellow members.